**Finding out which product a project bills under**

A project in Claude's new projects experience bills its usage under one product for its entire life, and that product is set at the moment of creation. An administrator on a Claude Enterprise plan who wants to see this assignment can call the Claude API's beta endpoint `GET /v1/organizations/analytics/projects`, named Get Project Usage, with a key that has the `read:analytics` scope. The answer appears in each row's optional `product` field, which is left out when the product is not known.